When Claude's answers in Slack lack context that a team assumed it would have, one possible cause is narrowed workspace search. If search is limited to public channels Claude has been added to, messages in the remaining public channels can't be found. That limit comes from the **Only channels Claude is in** value of Claude Tag's **Channels Claude can search** setting. For most organizations, the default of **All public channels** can stay as it is.